**Q: A teammate invited me to our Claude Console organization, and I thought any member could enable App Attest from there without touching Xcode. Am I missing something?**

Two things. Setting up App Attest, the authentication that lets an iOS or macOS app call the Claude API directly from the device, takes the admin role in your Claude Console organization, so check which role you hold. You also need your Apple Developer Team ID for the registration.

Xcode is part of the job too: open your app target, go to **Signing & Capabilities**, and add the **App Attest** capability. Registration in the Claude Console and the capability in the Xcode project are both steps of the setup.